A team that mostly wants to compare easy cases against hard ones would like its Claude app's eval table divided by difficulty bucket. Another team may prefer topic. The `/claude-api build-eval` report takes its section headers from whichever label comes first on the `results.jsonl` row, and it shows the remaining labels as chips next to the prompt in the eval and transcript views. The labels live in the ordered `tags` list, and the first position is `tags[0]`.

```json
{"tags": ["hard", "refunds"]}
```